Two developers at a game studio compare notes. When Claude reaches for the build server's release checklist, Ilya is asked to approve it, while Sam, working hands-off, usually sees no question at all.

The checklist is an MCP skill, a skill that an MCP server provides to Claude Code, and the difference comes from their permission modes. Ilya uses Manual mode. In Manual or `acceptEdits` mode, you see a prompt when Claude tries to load an MCP skill. Sam uses auto mode, where a classifier replaces most prompts. The classifier decides without reading the skill.

If Sam wants to be asked, an ask rule or the **Restrict to Always ask** option requires approval on each load by Claude, including in auto mode. MCP skills require Claude Code v2.1.331 or later, or v2.1.347 or later from claude.ai connectors.